**Pairs of Claude Messages API features that are easy to mix up**

*Bash tool and code execution tool.* Both involve Bash. With the bash tool, Claude requests shell commands that run in a session preserving state between commands. With the code execution tool, Claude runs Python and Bash code inside a sandboxed container. A third tool, the Anthropic-defined text editor tool, covers viewing, creating and editing text files.

*OpenAI SDK compatibility and Apple Foundation Models.* Each connects Claude to another company's developer tooling. The first lets the OpenAI SDK call the Claude API and is meant for testing and comparing models. The second is a Swift package that offers Claude as a language model in Apple's Foundation Models framework.

*Automated monitoring and human review under Enterprise Frontier Safeguards.* This feature gives eligible organizations Zero Data Retention (ZDR) on Claude's most capable models. Automated safety monitoring still flags cases, but Anthropic Human Review is always off, so review falls to the organization's team. Encrypted copies of prompts and responses, called Sealed Safety Data, go to storage that the organization owns.

*The Safety Cases API and Enterprise Frontier Safeguards for customer traffic.* Both belong to Enterprise Frontier Safeguards and serve different purposes. The Safety Cases API is for handling flagged cases: your tools list Safety Cases, read their flagged messages and submit your team's response. The customer traffic option is about who is covered, since it allows an approved company to offer the safeguards to its own eligible customers.